Claude Opus 5 stands apart among fast mode models because it alone has research preview status. Fast mode is the Claude setting that raises output tokens per second by up to 2.5x. The preview status applies on the Claude API, for the Messages API and for Managed Agents. Every other listed model has the status available. Fast mode on Claude Opus 5 is not listed for Microsoft Foundry or for either Claude Models on Google Cloud platform (Anthropic managed or Google managed).